**Claude in Microsoft Foundry: what general availability covers**

Claude, Anthropic's family of AI models, is generally available in Microsoft Foundry. Customers there can build production applications and enterprise agents with Claude while keeping the Azure authentication, billing and governance that they already have. Anthropic summarizes the offering with the line "Deploy frontier AI solutions safely and simply, using your existing Azure ecosystem."

Two parts of the arrangement concern money. The first is the invoice: Claude usage in Microsoft Foundry appears on the customer's Azure invoice alongside other services. Anthropic calls this consolidated billing and says that it simplifies expense management. The second is procurement. Claude models in Microsoft Foundry are eligible for the Microsoft Azure Consumption Commitment, abbreviated MACC. This part carries a condition, because it applies to customers who have a Microsoft Azure commitment. For those customers, Claude usage counts toward their MACC, an arrangement that Anthropic labels unified procurement.

A third part concerns where the models run. Inference is the step in which a model processes a request and produces a response. New with general availability, inference can run on Azure infrastructure in a US data zone. Anthropic operates that inference, so the infrastructure belongs to Azure while the operator is Anthropic.

In summary, the customer's existing Azure setup supplies authentication, billing and governance; the Azure invoice records Claude usage; a MACC, where the customer has an Azure commitment, counts that usage; and a US data zone on Azure infrastructure is available for inference.